A veterinary clinic's lone programmer wants an autonomous helper that drafts vaccination reminders, but she has never used anything from Anthropic and wonders what must exist before the first line of code. Claude Managed Agents, a beta feature for running autonomous agents, asks for two things when it is used through the Claude API. First comes a Claude Console account: she signs up at https://platform.claude.com/, or signs in if the clinic already gave her one. Second comes one way to authenticate. She can install the `ant` command-line tool and run `ant auth login`, which is the recommended route for local development, or she can create an API key and put it in the `ANTHROPIC_API_KEY` environment variable. One option is enough, so she follows the steps for whichever she picks and skips the other.